A platform engineer builds the container image that his team uses for Claude Code sessions. He wants one feature, workflows, switched off in every container, and he prefers to configure the image through environment variables instead of shipping another settings file.

Claude Code offers both routes for this. The `disableWorkflows` setting disables workflows, and the environment variable `CLAUDE_CODE_DISABLE_WORKFLOWS` set to `1` is its equivalent. Since his image is configured through the environment, the variable is the natural choice, and his entry script sets it before launching:

```bash
export CLAUDE_CODE_DISABLE_WORKFLOWS=1
claude
```

A colleague who keeps her configuration in settings files could reach the same result with `disableWorkflows` and skip the variable entirely. Either way, Claude Code runs with workflows disabled.